At a marketing agency, an internal admin panel has a button that raises an employee's Claude budget. A copywriter asked for more, a manager clicked the button, and the new cap took hold. Yet her ask still appears in the list awaiting a decision.

This is expected behavior in the Spend Limits API for Claude Enterprise organizations. The button calls `POST /v1/organizations/spend_limits`, which writes a per-user override, a cap for that one member. It does not resolve the member's spend limit increase request, the record of her asking for a higher cap. That request is left untouched and remains pending.

When a member has a pending request, have the panel call `POST /v1/organizations/spend_limit_increase_requests/{id}/approve`, which resolves the request and writes the override together. Either call requires an Enterprise Admin API key with `write:spend_limits`.